**Six of us on the security team want access to the Claude Cyber Verification Program. Do we each fill out an application?**

Please don't. The Cyber Verification Program (CVP) takes one application per organization, and other users in the organization shouldn't apply separately. Who submits it depends on the type of account:

- **Claude accounts:** an Owner or Primary Owner submits the application.
- **Claude Console accounts:** an Admin submits the application.

If none of the six of you holds one of those roles, ask the person who does to file it for the organization. Confirm first that it's the organization where you'll use CVP, since approval doesn't carry over to other organizations.